**Q: How do I know my prediction pipeline isn't just giving good scores to anything? What controls does binder-gauntlet ask for?**

Check A3 of the binder-gauntlet skill (Anthropic's anthropics/life-sciences repository) sends controls through the identical protocol used for the designed binders.

Positive controls are a natural partner or known binder of the target, extracted from a deposited complex if one exists, plus an engineered high-affinity variant if one is public.

There are three kinds of negative control: composition-preserving scrambles of several designs, a well-folded unrelated protein of similar size, and a decoy target. For the decoy, the designs are folded against an unrelated protein of the same fold class as the real target.

Claude reports the score distributions and where each design falls in them. A design that scores with the negatives fails this check.